To check where Claude's answer about an email thread, a meeting, or a document came from, look at the citations in the response. They identify the emails, calendar events, or documents used and link to the originals when available. Getting such an answer starts with an ordinary question that requires Gmail, Calendar, or Drive data, and Claude works out automatically which tools the question calls for. This is how Claude's Google Workspace connectors operate in a conversation.